An online tutoring company runs an agent that coaches students through long essay revisions. When a conversation grows too large, the developer's script simply deletes the oldest messages, and the agent then forgets the thesis that the student settled on at the start.

Compaction suits this case better than deletion. It is a context engineering strategy that distills the contents of the context window into a high-fidelity summary. The agent carries on from that summary with minimal performance degradation when the conversation gets long.

Anthropic's API provides it first-party as server-side compaction, so the developer does not need to build summarization infrastructure. The application serializes the resulting compaction block back to continue the conversation. If the summary must keep particular things, such as the agreed thesis and outstanding edits, the default compaction prompt can be replaced with one that preserves them.